A figure of 96.5% is what one model's `high` effort run on Anthropic's SWE-bench Pro subset would show if a single attempt were left out. That attempt was stopped early by the evaluation environment's safety monitor, and Anthropic counts it as a failure although its changes had passed the tests by then. The model is Claude Fable 5.2, for which `high` is the default effort on the Messages API. It was measured once at `high` and once at `low`, so neither figure is an average of repeated runs.